Told that "the lifetime is too short", an engineer on a storm-alert texting service changes the only lifetime number he remembers, the `600` in his federation rule. The service, which runs on Azure Functions with a managed identity, still can't authenticate to the Claude API.

He edited the wrong setting. Anthropic's Workload Identity Federation has two lifetimes, on two different resources:

- `max_jwt_lifetime_seconds` belongs to the federation issuer, the record for his Microsoft Entra tenant. It limits how long-lived an incoming Entra token may be. Managed identity workloads need `86400`, and that longer window also keeps a leaked Entra token exchangeable for longer.
- `token_lifetime_seconds` belongs to the federation rule. It is the lifetime of the Anthropic access token that the exchange returns, `600` in the Azure example, and says nothing about the Entra token.

The SDK refreshes the access token for him, so `600` can go back, and the issuer is what he edits.